**How the application container locates the token its sidecar wrote**

In a Kubernetes pod that calls the Claude API through SPIRE federation, one container writes the identity token and another reads it. The writer, spiffe-helper, places the JWT-SVID (SPIRE's signed JWT for the workload) under its `cert_dir`:

```text
cert_dir = "/var/run/secrets/anthropic.com"

jwt_svids = [{
    jwt_audience       = "https://api.anthropic.com"
    jwt_svid_file_name = "token"
}]
```

Joining the directory and the file name gives `/var/run/secrets/anthropic.com/token`. The application container learns that location from an environment variable set on it, `ANTHROPIC_IDENTITY_TOKEN_FILE`.